A user of Anthropic's Marketing plugin can get content examined against brand guidelines in two ways. One is to ask in ordinary language for a review, check or audit of the content against those guidelines. The other is to run a slash command whose argument hint reads `<content to review>`:

```
/brand-review <content to review>
```

Either route triggers the plugin's `brand-review` skill, which lives in the GitHub repository anthropics/knowledge-work-plugins.